So that an advisor can later find whatever a run left behind in a connected system, the closing chat message lists each item that was created or renamed, in everyday language. One sample line reads: "Along the way, in order to generate these materials, I created the Henderson Family — Pre-Meeting 2026-09-25 portfolio for you in [system]." The line informs the advisor and does not seek approval again. Anthropic's Claude for Financial Advisors plugin requires this in its `/pre-meeting` skill.